A developer of a recipe-planning service has sketched a separate collection of persistent notes for each cuisine, twelve in all, and plans to hand the agent every one of them in each conversation.

That design exceeds a limit in Claude Managed Agents. A session supports at most 8 attached memory stores (beta), where a memory store is a collection of text documents that persists across sessions. All of them go in the `resources` array when the session is created, and none can be added later.

Since each memory in a store is addressed by a path, the cuisines can be directories in one store, for example `/thai/notes.md` and `/greek/notes.md`. A store holds up to 10,000 memories. Separate stores, within the 8, suit cases where parts of memory have different owners or access rules.